Section rolled out Claude for teams to its 25-person team, according to Anthropic's case study on the AI workforce transformation company. Its marketing team used Claude Projects to build a "voice of the customer" repository, uploading survey data and market research to it. The marketers then worked with Claude to hone the company's positioning and its ideal customer profile.